A product marketer receives market reports full of charts. Before asking his Python research agent anything, he retypes the plotted numbers into the prompt.

Enabling the `Read` tool in the Claude Agent SDK removes that step. `Read` lets Claude analyze images, PDFs and other visual content, which covers charts in market reports, diagrams in technical docs and screenshot comparisons.

```python
from claude_agent_sdk import ClaudeAgentOptions, ClaudeSDKClient

messages = []
async with ClaudeSDKClient(
    options=ClaudeAgentOptions(
        model="claude-opus-5-5",
        allowed_tools=["WebSearch", "Read"],
        max_buffer_size=10 * 1024 * 1024,
        setting_sources=[],
    )
) as agent:
    await agent.query("Analyze the chart in market_share.png")
    async for msg in agent.receive_response():
        messages.append(msg)
```

The `max_buffer_size` line guards against a possible failure. Its default is 1MB (1,048,576 bytes), and images are base64-encoded in messages, which enlarges them and can cause a buffer overflow error. Here it is raised to 10MB. Since `ClaudeSDKClient` keeps conversation history, he can then ask for web searches that validate the chart's findings.